**Q: What decides whether Anthropic's privacy arrangements carry over when Claude is reached through a cloud vendor? Is it simply "Anthropic direct versus everyone else"?**

The deciding factor is the data processor, and the split runs through Google Cloud itself. Anthropic processes the data on Claude Models on Google Cloud (Anthropic managed), so its zero data retention (ZDR) and HIPAA readiness arrangements are available there. ZDR means that prompts and responses aren't stored at rest once the response is returned, except where needed to comply with law or combat misuse.

On Claude Models on Google Cloud (Google managed) and on Amazon Bedrock, the cloud provider is the processor. For those two platforms, the equivalent controls are described in the provider's own data retention and compliance policies.